Primary owner is the Claude Enterprise role with the full choice of scopes when creating an Enterprise Admin API key, the credential for the Admin API and the Compliance API. Someone in that role can select any scope. The organization owner role can also create a key but has two limits: only Compliance API scopes can be selected, and only on a key for that person's own organization. Creating a key requires one of these two roles.